**nvflare-diagnose-job**

`nvflare-diagnose-job` is the diagnosis skill in the NVIDIA FLARE plugin in the Claude marketplace. It is for cases where a user asks why a reported failure signal occurred in an NVFLARE (NVIDIA FLARE) job. Its description names six signals: the job failed, stalled, timed out, lost clients, ended with `EXECUTION_EXCEPTION`, or produced suspicious errors.